A fixed set of answers is a prompting technique used in the Claude Cowork account tracking prompt. The phrase "red, yellow, or green" gives Cowork only three statuses to pick from, which makes it commit to one instead of hedging. The prompt pairs this with the words "with the reason", so the health call is defensible when leadership asks about it.